Upgrading a Zoom Meeting SDK or Video SDK integration calls for knowing Zoom's version policy and the steps of an upgrade. Both topics are gathered in one reference file of the partner-built Zoom plugin for Claude, found in the anthropics/knowledge-work-plugins repository on GitHub. That file is the SDK Upgrade Guide, `skills/general/references/sdk-upgrade-guide.md`. When the job is a customer upgrade that starts from an older release and ends at the latest, the guide hands off to `sdk-upgrade-workflow.md`, a migration workflow that goes version by version using the changelog and RSS.